Every quarter, a financial analyst builds a workbook of results and then turns it into a presentation for leadership. She would like an assistant that keeps track of what it learned from the numbers when the work moves to the slides. Anthropic's answer, in its April 2026 article on enterprise deployment, is Claude Cowork, its agent for the desktop, used together with two other products: Claude for Excel and Claude for PowerPoint. Paired with them, Claude Cowork can carry context across spreadsheets and slide decks in a single workflow. The pairing is the condition that Anthropic states for this ability. For the analyst, that means using Claude Cowork along with Claude for Excel and Claude for PowerPoint, so the spreadsheet stage and the deck stage belong to one workflow with context carried between them.